Carlos trains junior developers on Claude Code. They approve permission prompts for the team's deploy tool without knowing what it touches, and the grey sample text in the empty prompt suggests tasks unrelated to their project.

Claude Code 2.1.333 (November 30, 2026) added two render sites, which are places in the interface where a mod (plugin code that extends Claude Code) can draw. The `Ask` render site lets a mod explain a tool's permission prompt by drawing above it, so Carlos can show a note about the deploy tool there. The `Placeholder` render site lets a mod set the empty prompt's dim example line, so he can suggest a task from the team's project.

Anyone who simply wants the "Try …" examples gone can turn off the "Example prompts" switch in `/plugin`, added in the same release.